Older versions of the Claude API code execution tool carry no guarantee of staying compatible with newer models. When adopting a new model, check which tool versions it supports, and prefer the newest version that your integration can handle. `code_execution_20250522` is one such older version. It is Python only, and there is an upgrade path for migrating from it to the latest tool version.